**QuickDesign voice-continuity reference**

The file `voice-continuity.md` is a reference in the QuickDesign skill, kept in the anthropics/claude-plugins-community GitHub repository. It tells Claude how to make every segment of a multi-segment UGC (user-generated content) video sound like one person. Its instruction is to use the native `audio_urls` reference parameter of Seedance 2.0 R2V (reference-to-video), which the QuickDesign CLI exposes as `--reference-audio`. It explicitly rules out building a chain of text-to-speech (TTS), voice cloning and lipsync for this job.